**The `compaction` param and the Ruby tool runner**

The `compaction` param, part of the `compact-2026-09-04` beta, makes a request return a single `compaction` block that replaces the messages it summarizes. It can't be set on the Anthropic Ruby SDK's beta tool runner, because every request in the loop would compact again. Use `#compact_before_next_turn` on the runner instead, which schedules a compaction for after the current turn.

```ruby
runner.compact_before_next_turn
```